`idle` is the state to wait for after interrupting a Claude Managed Agents (beta) session on Claude Models on Google Cloud (Anthropic managed). A session that is still running can be neither archived nor deleted. Once it is `idle`, two options exist. Archiving preserves the history and blocks new events. Deleting is permanent and removes the record, the events, and the sandbox, so it suits a session whose history is no longer needed.